**My validation regex for Claude API model IDs accepts `claude-sonnet-4-6` but rejects the full Haiku 4.5 ID. What pattern am I missing?**

The dated one. Claude models released before the 4.6 generation have a snapshot date as the last part of their Claude API model ID, written as year, month and day:

```text
claude-{name}-{major}-{minor}-{YYYYMMDD}
```

Claude Haiku 4.5, for instance, is `claude-haiku-4-5-20251001`. Your regex handles the dateless format, `claude-{name}-{major}[-{minor}]`, which began with the Claude 4.6 generation, so it needs a second branch for a trailing eight-digit date. Other platforms can write these earlier models differently, so this pattern shouldn't be assumed to cover Amazon Bedrock or Google managed IDs on Google Cloud.